Amazon Bedrock private offer holders should contact their Anthropic or AWS account representative before getting started with Claude Platform on AWS, the Anthropic-operated platform billed through AWS Marketplace. The purpose of the conversation is to ensure that discounts are applied correctly. It has to come first because usage incurred before the private offer is accepted cannot be discounted retroactively.